# The two halves of Chat and Cowork unified activity

The List User Activity endpoint of the Claude API, `GET /v1/organizations/analytics/users`, returns activity metrics for each member of an organization. It is available on a Claude Enterprise plan and needs an API key with the `read:analytics` scope. Chat and Cowork unified is the mode that puts Cowork's features inside claude.ai chat. Activity recorded while a member had it turned on is reported in `chat_cowork_unified_metrics`, an object that is omitted from the response where the mode is not available.

The object has two parts. The `sessions` part, of type `AnalyticsChatCoworkUnifiedSessionsMetrics`, holds Cowork session activity. Every field in it is the same measure as the field with that name in `cowork_metrics`, taken over the time the mode was on.

The `chat` part is less uniform. Fields such as `distinct_projects_created_count`, `distinct_projects_used_count`, `distinct_skills_used_count` and `shared_conversations_viewed_count` repeat the definitions of their namesakes in `chat_metrics`, applied to activity under the unified mode.

The message counts need more care. `chat.message_count` is the number of chat messages sent with the mode on, but a chat can start counting as a Cowork session partway through, for example when Claude runs code or edits a file in it. Later messages in that chat can then land in `sessions.message_count` instead. For that reason `chat.message_count` should not be compared directly with `chat_metrics.message_count`.

The same split affects `chat.thinking_message_count`, the number of chat messages that used extended thinking under the unified mode. It excludes any message that counts in `sessions.message_count`, and `sessions` has no thinking count of its own.